An engineering manager at an online shop has two items stuck on her list: checkout feels slow, and an old interface still has callers spread over three codebases.

Anthropic used both situations as examples when it announced redesigned Claude Code projects in beta on September 17, 2026. In the first, the user configures a project, sets a goal to reduce the app's checkout p75 latency, and asks Claude to profile each endpoint, test optimizations and open PRs in parallel threads, which are the sessions that do a project's work. In the second, the user connects API, web and mobile repos and sets a goal to retire a deprecated v1 endpoint. Claude creates a thread per repo to migrate the callers, run the tests and open PRs, then tells the user which PRs need to merge first.